**Worked example: rolling out new features in a Claude Enterprise organization**

A design firm on the Claude Enterprise plan wants to adopt several features. Three people with built-in roles are involved: Dana is an Owner, Luis is an Admin and Mei is a User.

*New version of projects (beta).* Mei already creates chats, modifies them and uses projects, as every built-in role can. She asks Luis to turn on the new version of projects, but Admins cannot. Dana turns it on, and from then on Mei, Luis, Dana and the Primary Owner can all use it.

*Integrations and sharing.* The firm also wants a native integration, a custom integration and project sharing. Each of these goes to Dana, since enabling them requires an Owner or the Primary Owner. Enabling capabilities or public projects would follow the same rule, which holds on Team plans as well.

*Explore (beta).* Dana switches Explore on. Luis then takes over featuring and removing artifacts on Explore, a permission that Admins share with Owners and the Primary Owner. When he wants to know how much Explore is used, he has to ask Dana, because viewing Explore usage is closed to Admins.

*Smart reports and Smart Reports MCP (beta).* On Enterprise plans, an Owner or the Primary Owner controls whether these are on. Dana turns them on, and Luis can now use them. Mei cannot. Here the outcome differs from the projects beta, where turning the feature on opened it to Users too.